**Changing a clinic's supervision model after setup**

A professor's first choice of supervision model in Claude for Law School Clinics is not permanent. Moving from a formal review queue to lighter-touch supervision, for example, is done by editing the plugin's configuration file. Updating the plugin does not erase that setting, since the configuration lives at a location that doesn't depend on the version. The file is:

```
~/.claude/plugins/config/claude-for-legal/legal-clinic/CLAUDE.md
```